"Remix" is the button used to edit an existing design system in standalone Claude Design (claude.ai/design). Start in your Claude Design organization settings and click "Open" next to the design system you want to edit. The "Remix" button sits in the upper right corner, and clicking it opens a chat interface on the left side of the window. In that chat, you work with Claude to change the design system.